`makeNWSRequest`, the National Weather Service fetch helper in the Go Model Context Protocol (MCP) weather server, returns an error in four cases. Failing to create the request, to send it, or to decode the JSON each produces an error that wraps the cause with `%w`. A status other than `http.StatusOK` produces an error containing the status code and the response body:

```go
if resp.StatusCode != http.StatusOK {
	body, _ := io.ReadAll(resp.Body)
	return nil, fmt.Errorf("HTTP error %d: %s", resp.StatusCode, string(body))
}

var result T
if err := json.NewDecoder(resp.Body).Decode(&result); err != nil {
	return nil, fmt.Errorf("failed to decode response: %w", err)
}
```